A developer looking for the current code of Anthropic's Slack app for Claude Managed Agents should open the Claude Quickstarts repository rather than the cookbooks. The address is https://github.com/anthropics/claude-quickstarts/tree/main/managed-agents/slack. The earlier location, `managed_agents/slack` in `anthropics/claude-cookbooks`, carries a README announcing the relocation under the title "Slack × Claude Managed Agents has moved". Managed Agents is the hosted runtime in which Anthropic runs stateful agents that use tools.